A reach of 200+ platforms is what one Claude marketplace listing claims for its plugin. Across those platforms, the listing says, a user can do three things: query data, analyze performance and manage ad campaigns. The stated coverage spans six areas, namely advertising, analytics, social media, customer relationship management (CRM), ecommerce and email marketing. The plugin making this claim is Supermetrics Marketing Analytics.